**Q: I deploy to the edge rather than to a regular Node server. Does the official Claude library for TypeScript run on Cloudflare or Vercel's edge platform?**

Yes. Cloudflare Workers and the Vercel Edge Runtime are both supported runtimes of the Anthropic SDK for TypeScript, so code deployed to either can call the Claude API through it. The package is the same one that Node.js projects use:

```sh
npm install @anthropic-ai/sdk
```

These two sit alongside Node.js 20 LTS or later (non-EOL versions), Deno v1.28.0 or higher, Bun 1.0 or later and Nitro v2.6 or greater. Should you need a runtime environment that isn't covered, open an issue on the SDK's repository, `anthropics/anthropic-sdk-typescript`, or upvote an existing one.